Building a program that will take tool calls from Claude over HTTP, Lena starts the way she starts every Node.js service. She opens a list of web frameworks to pick from and drafts middleware for parsing request bodies.

With the MCP TypeScript SDK, which also works from plain JavaScript, she can skip that step. The SDK depends on Express, so an MCP server (a program that gives Claude tools to call) needs no web framework installed separately. After `npm install @modelcontextprotocol/sdk zod`, one function hands her a ready-made app:

```js
import { createMcpExpressApp } from '@modelcontextprotocol/sdk/server/express.js';

const app = createMcpExpressApp();
```

The returned value is an Express app with JSON parsing and localhost protection built in. Lena adds her route to it with `app.post('/mcp', ...)` and starts it with `app.listen`, as Anthropic's quickstart "Build your first MCP server for Claude" does.